A coding assistant built on Claude can give better autocomplete and answer questions about a codebase better if a summarized version of that codebase stays in the prompt. A chat agent can run long conversations more cheaply and quickly, especially when they carry lengthy instructions or uploaded documents. Anthropic names both cases as uses for one feature that holds reusable context between API calls: prompt caching.